**Which create calls will fail on a self-hosted Claude Managed Agents server that nobody has configured yet?** *I'm writing a smoke test for our coding agent, which uses a GitHub repo, an MCP server, and a secret in an env var.*

All three pieces depend on features that are off after installation, and each one blocks a different operation:

| Feature not set up | Blocked operation |
| --- | --- |
| MCP servers | Saving an agent that names an MCP server |
| Git repositories | Creating a session with a `github_repository` resource |
| Environment variable credentials | Creating an `environment_variable` credential |

The repository problem shows up at session creation, so a test that only saves the agent won't catch it. Enable all three features in the server's settings first.